**Q: Does `--workspace-id` mean the same thing on every `ant` command? I'm about to script some Admin API calls and don't want surprises.**

No, there are two flags with that name in the `ant` CLI for the Claude API.

The global `--workspace-id` is for API keys scoped to the organization. It takes a workspace ID in the form `wrkspc_...` and sends it as the `anthropic-workspace-id` header. Setting the `ANTHROPIC_WORKSPACE_ID` environment variable does the same job:

```bash
ant models list --workspace-id wrkspc_...
```

Admin API commands define their own `--workspace-id`. On those commands, the value names the workspace that the command manages. For your Admin API script, read the flag as the target of the operation, and append `--help` to a subcommand to see the flags it takes.